**Does `multiagent_20261001` need its own beta header?**

It needs the regular Claude Managed Agents one, `managed-agents-2026-04-01`. The `multiagent_20261001` type is the value of an agent's `multiagent` field that configures subagents, an advisor and dynamic workflows. Outside Amazon Bedrock it works under that beta header, with no additional header for multiagent use.

If you call the API through an SDK, the header is set automatically on all `client.beta.agents.*` and `client.beta.sessions.*` calls, so there is nothing to add by hand. Should the API reject the type, read the error it returns and leave the beta headers as they are.

Amazon Bedrock is the exception: `multiagent` accepts only the older `coordinator` type there.